**Q: I've built plenty of models where depreciation is left out of the opex block. The initiating-coverage template keeps it out of operating expenses as well, doesn't it?**

No, it puts depreciation inside that block. The income statement template in the initiating-coverage skill (Task 2, equity-research plugin, Anthropic's financial-services repository) lays out operating expenses this way:

```
OPERATING EXPENSES
Total R&D
  % of Revenue
Total S&M
  % of Revenue
Total G&A
  % of Revenue
Depreciation & Amort.

Total Operating Exp.
  % of Revenue
```

Research and development, sales and marketing, and general and administrative expenses each get a percentage-of-revenue row. Depreciation & Amortization is the fourth line and has no percentage row of its own. The four lines sum to Total Operating Expenses, which is again shown as a share of revenue.